`mcp-tunnel-token` and `mcp-tunnel-cert` are Kubernetes Secrets that an operator creates by hand when deploying a Claude Platform MCP tunnel (research preview) with Helm and without programmatic access. A deployment with programmatic access stores credentials differently: its setup component creates a single Secret that takes the name of the Helm release, which is `mcp-tunnel` in the documented commands. At teardown, the operator deletes whichever of these Secrets apply to the flow that was used.